Claude needs to know which parameters a tool takes, what type each one is, what each one means, and which ones cannot be left out. In the Claude Messages API, a tool definition states all of that in JSON Schema. Every parameter gets a name, a type and a description of its own, and a `required` list, such as `"required": ["project_id"]`, marks the parameters that must be given. The part of the tool definition that holds this JSON Schema is `input_schema`.